# How to Handle Outliers and Time Series Anomalies with the Data Analyst Plugin's statistical-analysis Skill

The `statistical-analysis` skill belongs to Anthropic's Data Analyst plugin, in the GitHub repository anthropics/knowledge-work-plugins. It treats an outlier, meaning a value far from the rest of the data, as something to examine before deciding its fate. Its instruction to Claude reads: "Do NOT automatically remove outliers."

**Step 1. Investigate.** Ask whether the value is a data error, a genuine extreme value or a member of a different population.

**Step 2. Act on the answer.**
- A data error gets fixed or removed. Negative ages and timestamps in year 1970 are the skill's examples.
- A genuine extreme stays in the data. Consider robust statistics, such as the median in place of the mean.
- A different population is segmented out and analyzed separately, as with enterprise versus SMB customers.

**Step 3. Report the treatment.** The skill's illustrative sentence is: "We excluded 47 records (0.3%) with transaction amounts >$50K, which represent bulk enterprise orders analyzed separately." It gives the count, the percentage, the cutoff, what the records are and where they went.

**For values in a time series,** the skill sets out its own sequence:
1. Compute an expected value, using a moving average or the same period last year.
2. Compute how far the actual value deviates from it.
3. Flag deviations past a threshold, typically 2-3 standard deviations of the residuals.
4. Separate point anomalies, which are single unusual values, from change points, which are sustained shifts.

The skill's 7-day moving average, suited to daily data with weekly seasonality, can supply the expected value:

```python
df['ma_7d'] = df['metric'].rolling(window=7, min_periods=1).mean()
```